**Q: `repository_forbidden_error` vs `repository_not_found_error` in Managed Agents. Difference?**

Both are `error.type` values on `session.error` events in the Claude API's beta Managed Agents sessions, and both reflect how the repository host answered. With `repository_forbidden_error`, the host refused access to the repository. With `repository_not_found_error`, the host reported the repository as not found.

Each carries `message`, `retry_status` and `repository_url`, which is a string or null. Keep them apart from a third type, `repository_authentication_error`, which applies when the host rejected the credentials, or required credentials and received none.